Delegating to Agents, a Claude marketplace plugin for handing bounded work to another AI agent, is an adaptation of earlier material. Its listing gives the credit in these words: "Adapted by Lex from SigmaStudioz from davidondrej/skills (MIT)." Lex from SigmaStudioz is therefore the adapter, and davidondrej/skills, marked MIT, is the work that was adapted.